Claude Dashboards and Claude Motion are two betas that Anthropic announced together in a Claude changelog entry dated October 8, 2026. The entry was tagged as a feature under Artifacts. Its summary invited users to ask Claude for a dashboard that stays current with their data, which is the job of Claude Dashboards, or for an animated explainer built as editable code, which is the job of Claude Motion.